When pieces of work do not depend on each other, no piece has to wait for another to finish, and several LLM calls can handle them at the same time. Analyzing impact on a number of stakeholder groups fits this shape, since each group can be examined on its own. That stakeholder analysis is the example chosen in Anthropic's December 2024 Claude Cookbook notebook "Basic workflows", a set of non-production samples, for the pattern it calls parallelization.